Raising `max_tokens` to a large number, or sending a prompt that may keep Claude busy past 10 minutes, exposes a plain non-streaming Claude API call to network failures. Switch such calls to the streaming Messages API or to the Message Batches API. If the client sits on a network that cannot be trusted to stay up, batches help manage that risk: results are collected by polling, so one continuous connection is not a requirement.